**Questions and answers: throughput, purpose and a canceled meeting**

These answers report what Fiona Fung, Director of Engineering for Claude Code and Claude Cowork, said in her Code w/ Claude SF 2026 talk on running an AI-native engineering org.

*If Claude-assisted commits are going up, has a team succeeded?*

Fung said that this number alone does not show success. She listed a rise in Claude-assisted commits as one of three numbers worth tracking, alongside falling onboarding ramp time and falling PR (pull request) cycle time, but she told leaders, "don't confuse throughput with success." She counted throughput as one metric and said the real metric measures the thing the team is trying to solve.

*Did she dismiss throughput?*

She gave it a conditional role. With the right alignment, Fung said, throughput can help a team solve problems faster.

*What example did she give of a process that was no longer needed?*

Fung recalled a team she was once on that held an expensive weekly review with a large number of people in a meeting room. Attendees stayed on their laptops, raising their heads only when it was time to give their status report. She asked, "Why are we having this meeting again? It seems like an expensive use of our time." Everyone realized from that one question that the meeting wasn't needed, so the team canceled it.

*What did she ask leaders to do after the talk?*

Her final prompt was for each engineering leader to pick out a single piece of their engineering workflow and consider automating it, or even dropping it altogether.